**Data migration is the part that scares me most. What does Tessera AI offer there?**

For moving data, Tessera AI offers three automated steps: mapping, cleansing and validation. Governance and audit trails are built into that data work. Tessera AI's listing on the Claude Marketplace groups these features under the heading "Move data without surprises," which states the company's goal for this part of a migration. Tessera AI is powered by Claude and is aimed at enterprise transformations such as ERP and data migrations, so these data features sit alongside its mapping of code, configuration and transactions across a company's systems.